A team that works in interactive Claude Code sessions and also runs agents built on the Claude Agent SDK may want both to have identical project context. Putting that context in `CLAUDE.md` files achieves this, because both kinds of session can load them. Files are not the only way to supply context to an SDK agent, though. An application can skip them and pass the text straight to the agent through the `systemPrompt` option.